`.addBeta(AnthropicBeta.CONTEXT_MANAGEMENT_2025_06_27)` is the builder call that enables context editing, a beta feature of the Claude API, in the Anthropic Java SDK. The request goes through the beta client and yields a `BetaMessage`:

```java
import com.anthropic.models.beta.AnthropicBeta;
import com.anthropic.models.beta.messages.BetaMessage;
import com.anthropic.models.beta.messages.MessageCreateParams;
// ...
void main() {
    AnthropicClient client = AnthropicOkHttpClient.fromEnv();

    BetaMessage message = client.beta().messages().create(
        MessageCreateParams.builder()
            .model(Model.CLAUDE_OPUS_5_6)
            .maxTokens(1024L)
            .addBeta(AnthropicBeta.CONTEXT_MANAGEMENT_2025_06_27)
            .addUserMessage("Hello, Claude")
            .build());
}
```

The bare `void main()` is JDK 25 compact source style; on an earlier JDK, place the body inside `public static void main(String[] args)` in a class.